**Q: Which files in `~/.claude/` are low-risk to delete because Claude Code rebuilds them or I'd never notice?**

Two cached files cost you nothing. `~/.claude/cache/changelog.md`, the changelog copy shown by `/release-notes`, is refreshed in the background. `~/.claude/policy-limits.json`, the cached feature policy settings present for some account types, is refreshed automatically.

`~/.claude/remote-settings.json` is the cached copy of your organization's server-managed settings. Deleting it loses that cached copy, and Claude Code re-fetches it the next time it starts.

Three directories lose nothing user-facing when deleted: `~/.claude/debug/`, `~/.claude/plans/`, and `~/.claude/shell-snapshots/`. Don't extend this to `~/.claude.json`, `~/.claude/settings.json`, or `~/.claude/plugins/`, which hold your account details, preferences, and installed plugins.